A scrum master has inherited a calendar full of rituals that nobody remembers creating. Since her team adopted AI coding agents, several of them seem to accomplish nothing, and she wonders why they are still there.

At Code w/ Claude SF 2026, Fiona Fung, Director of Engineering for Claude Code and Claude Cowork, offered an explanation. Processes are put in place for a reason, she said, to close a gap or make something work better. When that gap no longer exists and the processes become obsolete, they rarely go away on their own. Fung reported that when the Claude Code team began using agentic coding as its default way of working, a lot of its existing processes stopped working. The team responded by rewriting its norms in four areas: planning, context gathering, code review and team makeup. Those four areas give the scrum master a list to examine.